Who hosts the infrastructure, and in which direction the data moves, separates the two ways of getting Claude Enterprise session data. If your client sends HTTPS queries to Anthropic-hosted systems with an existing Compliance Access Key and exports the answers, you are using the pull-based session endpoints of the Compliance API, local or remote. If records arrive as a stream at a collector you operate, after an admin set an OTLP endpoint and content-capture settings, and your own policies decide how long they are stored, that is push-based OpenTelemetry logging for Cowork and Claude Code.